**Is the `principal` in the `oauth_exchange` callback request always a logged-in user? I was going to treat `subject` as a user ID.**

Not always. On a self-hosted Claude Managed Agents server, `principal` is whichever caller created the session, and that can be the server API key. In that case the assertion callback receives this fixed value:

```json
{"issuer": "cma", "subject": "server"}
```

A single sign-on caller looks different: `issuer` holds that caller's `issuer_url`, and `subject` holds the caller's subject. For example:

```json
{"issuer": "https://login.example.com/oauth2/default", "subject": "00u1a2b3c4d5e6f7g8h9"}
```

Check for the `cma` and `server` pair before you look `subject` up as a person, because it marks a session made with the server API key.